The first response from the Python tutorial client for the Model Context Protocol (MCP) might take up to 30 seconds to return. The delay is normal. It covers the time in which the MCP server initializes, Claude processes the query and the tools are executed. Don't interrupt the process during this initial waiting period. Responses to subsequent queries are typically faster.